"cannot delete/archive while running." is the message of a 400 error that Claude Managed Agents returns intermittently from `sessions.archive()` or `sessions.delete()`. It shows up when a client makes either call immediately after the server-sent events (SSE) stream reports `session.status_idle`. That event is emitted slightly before the session's queryable status is updated, so the request can land while the status still reads `running`. Polling `sessions.retrieve()` until the status is something other than `running` avoids this race. A session with an open workflow run might still return a 400 after the poll.